# Choosing how Claude Tag authenticates to a custom MCP server

An admin who wants Claude Tag to use a custom MCP server has three decisions to make.

**Is the server reachable?** Claude Tag connects only to an MCP server that is a remote endpoint, available at a URL over the internet. Its sessions run in a cloud sandbox hosted by Anthropic rather than on anyone's computer, so a server that runs locally over stdio can't be connected. A server packaged as a desktop extension is ruled out for the same reason. Host it as a remote endpoint before going further.

**What kind of authentication does the server expect?**

| Option | How it works | Plugin needed? |
| :- | :- | :- |
| **Sign in** | An admin signs in to the server once, and Claude acts as that account | No |
| **Fixed headers** | Claude sends an API key or token in a request header, and nobody signs in | No |
| **Plugin and credential** | A plugin declares the server, and a custom connector holds another type of credential, such as **OAuth 2.0 client credentials** | Yes |

The first two rows both use the **MCP Connector** credential type, which connects the server without a plugin. Choose the third row when the server needs a credential type other than a sign-in or fixed headers.

**Where should the server be on?** Adding an MCP server from the **Claude's connectors** tab, found under **Organization settings > Claude Tag**, switches it on in every workspace and channel, unless its host is already listed on that tab. If that reach is too wide, add the server to a new bundle, so that it covers the places the bundle applies, or connect it for one workspace or channel.